**The Terraform removal command for an EFS bucket**

The removal command in the header of your bucket's Terraform file removes Anthropic's access to a customer-owned Amazon S3 bucket for Enterprise Frontier Safeguards (EFS, in beta). It targets only roles and their policies, so you keep your data. Run it in the folder that holds the file, with the region and values used at setup. Warnings about `-target` are expected. Check that every resource in the plan is an `aws_iam_role` or an `aws_iam_role_policy`, then type `yes`. A later apply creates the roles again.